# Short answers with careful reasoning in a Rust tutoring app

A math tutoring app in Rust needs Claude to reason through a problem but reply briefly. The developer currently pastes "keep it short, think hard" in front of every student question.

The Anthropic Rust SDK (beta) has separate methods on the `MessageCreateParams` builder for these settings. `system()` sets the system prompt, which holds the standing instruction. `thinking()` takes `ThinkingConfigAdaptive::new()` to select adaptive thinking. The effort level sits inside `output_config()`, as an `OutputConfig` with an `EffortLevel`.

```rust
let question = MessageParam::user("Why is 91 not prime?");
let params = MessageCreateParams::builder()
    .model(Model::ClaudeOpus5_6)
    .max_tokens(1024)
    .messages([question])
    .system("Be brief.")
    .thinking(ThinkingConfigAdaptive::new())
    .output_config(OutputConfig::new().effort(EffortLevel::High))
    .build();
let message = client.messages().create(params).await?;
```

The request targets `Model::ClaudeOpus5_6` at high effort, and the user message now contains only the student's question.